**Q: I'm new to the Claude API and writing my first request to take a service account out of a workspace. What values do I need to put in the URL?**

You need two IDs, both passed as string path parameters. The beta Remove Workspace From Service Account endpoint takes `service_account_id`, the ID of the service account, and `workspace_id`, the ID of the workspace:

```
DELETE /v1/organizations/service_accounts/{service_account_id}/workspaces/{workspace_id}
```

Replace each placeholder in braces with the real ID, keeping the service account first and the workspace last. Service account IDs are tagged with the prefix `svac_`, and workspace IDs with the prefix `wrkspc_`, so a swap is easy to spot. The request also needs an OAuth access token with the `org:admin` scope. An Admin API key is not accepted.